`navigate`, `read_page`, `get_page_text` and `find` are web-specific actions of the browser tool in Anthropic's claude-quickstarts `browser-use-demo`. `navigate` requires text, either a URL or "back"/"forward" to move through history. `read_page` returns the DOM tree with element refs, the identifiers used to target elements, and `text="interactive"` filters the result. `get_page_text` extracts all text content from the page. `find` requires text, searches for it and highlights the matches.